**Q: Where does Uber's CISO see multi-agent security work heading?**

Toward one agent per service. Philip Martin, Uber's Chief Information Security Officer (CISO), described this as something he can imagine "in the not-too-distant future," in an interview that Anthropic published on October 13, 2026. In his picture, each service has an associated agent that understands the service very well. Those agents talk to each other about the threat model, the same way the services themselves might talk in production, sharing things like "this is my threat model, this is where my data comes from." Martin predicted that this "team-of-agents effect" would take security work to the next level of efficacy.